**Q: I'm writing the `skills/list` handler for my MCP server and planned to return just a name and description per skill. Is that enough?**

No. SEP-2640, the MCP Skills Extension proposal created on 2026-04-23, requires three fields in every entry of a `skills/list` result:

- `uri` is the resource URI of the skill's `SKILL.md`, such as `skill://git-workflow/SKILL.md`.
- `frontmatter` is a verbatim copy of the YAML frontmatter from that `SKILL.md`, rendered as JSON.
- `resources` describes the skill's files, either as an array with digests and sizes or as the string `"dynamic"`.

The name and description belong inside `frontmatter`, together with every other field the author wrote, such as `license` or `metadata`. SEP-2640 has Final status and doesn't reflect later changes to the protocol, for which the current MCP specification is authoritative.